**The computer use toolset compared with earlier versions**

`computer_toolset_20260801` is Claude's generally available computer use tool, and it needs no beta header. The earlier `computer_20251124` and older versions are beta on the Claude API, Claude Platform on AWS, Amazon Bedrock, Vertex AI and Microsoft Foundry. Claude Opus 5.6 and Claude Sonnet 5.6 require the toolset, on Amazon Bedrock too, because they reject the earlier tools. Claude Fable 5.2 and Claude Mythos 5.2 take the toolset wherever computer use is offered.